# Design note: progress display for a research assistant built on Claude

**Problem.** Our assistant streams answers from Claude Sonnet 5.6, and the screen stays blank during long reasoning. We want a one-line status, not the reasoning itself.

**Proposal.** Adopt thinking titles, a beta feature in which Claude streams brief lines describing its current work. A Messages API call receives them when three things are true: the response is streamed, `thinking.display` equals `"titles"`, and the request includes the beta header `thinking-display-titles-2026-12-01`.

**Constraint on architecture.** Part of the product runs on Managed Agents, and titles cannot be used there. An agent definition contains no `thinking` field, which leaves nowhere to set a display value. The Messages API is the only API that offers titles, so the agent screens will follow progress through session events instead.

**Hosting options.** The choice of cloud stays open. The Messages API offers titles in beta, for every model the feature supports, on each of these:

- Claude API
- Amazon Bedrock
- Claude Platform on AWS
- Claude Models on Google Cloud (Anthropic managed)
- Claude Models on Google Cloud (Google managed)
- Microsoft Foundry

The Amazon Bedrock `bedrock-runtime` endpoint has its own model list, which includes Claude Sonnet 5.6, and Claude 4.6 and earlier models there might reject the header with a 400 error.

**Data handling, for the record.** Titles qualify for zero data retention (ZDR), subject to the restrictions on Covered Models. That status covers `/v1/messages` called with `display: "titles"`. Titles are not HIPAA eligible.

**Accepted trade-off.** Titles replace the summary in each thinking block, so these requests will not also receive thinking summaries.